`POST /v1/environments/{environment_id}/work/{work_id}/stop` asks the self-hosted worker that is handling a particular Claude Managed Agents session (beta) to shut that session down. The CLI command is `ant beta:environments:work stop`. In the Python SDK, the work ID is positional, the environment ID is a keyword argument, and the returned work item has a `state`.

```python
import os

import anthropic

client = anthropic.Anthropic()

work = client.beta.environments.work.stop(
    os.environ["ANTHROPIC_WORK_ID"],
    environment_id=os.environ["ANTHROPIC_ENVIRONMENT_ID"],
)
print(work.state)
```